A network administrator watches outbound traffic from developer laptops that use Claude Code through Google's Vertex. She spots requests to downloads.claude.ai and wants to know what they are and whether she can stop them.

They come from a change in Claude Code 2.1.311. On Bedrock, Mantle, Vertex and Foundry, Claude Code now loads model settings from a signed file on downloads.claude.ai. To turn this off, she sets an environment variable on those machines:

```bash
CLAUDE_CODE_MODEL_CATALOG=off
```

With it set, Claude Code no longer loads model settings from that signed file. The same setting applies to colleagues who reach Claude through Bedrock, Mantle or Foundry.